**`claude plugin list` and `claude plugin details`**

Two shell commands confirm that a Claude Code plugin loaded after installation:

```bash
claude plugin list
claude plugin details my-first-plugin
```

`claude plugin list` prints the installed plugins; one installed from a marketplace named `my-marketplace` appears as `my-first-plugin@my-marketplace` with `Status: ✔ enabled`. `claude plugin details` takes the plugin's name and shows what it loaded under the heading `Component inventory`. For a plugin whose only component is a skill named `hello`, that inventory reads `Skills (1)  hello`.